**When to check that the proxy forwards and streams**

A proxy serving Claude Code self-hosted runners (public beta for Team and Enterprise plans) should send the session's event stream request onward, relay headers and data the moment they come in, and keep the connection alive. That stream is how Anthropic delivers messages to a cloud session. Review those three behaviors when the runner's log shows `SSE liveness timeout` or `SSE connect failed (no response in 30s)`. Runners older than v2.1.287 log such lines later or not at all, and the guidance assumes the default `--log-level info`.